Upgrading the code execution tool from the legacy `code_execution_20250522` to a current version (`code_execution_20250825` or later) changes what the Claude API sends back. The previous blocks for Python execution responses are no longer sent. New response types for Bash and file operations take their place: `bash_code_execution_result` and `text_editor_code_execution_*_result`. Applications that parse responses programmatically should review that handling as part of the upgrade.